`client.beta.files.download` fetches the content of a Claude Managed Agents session file in the Ruby SDK. It takes a file ID, such as `files.data[0].id` for the first entry of a session's file listing. Calling `read` on the returned object gives the content, and Ruby's `File.binwrite` stores it on disk under a chosen name, here `output.txt`.

```ruby
files = client.beta.files.list(scope_id: "sesn_abc123", betas: ["managed-agents-2026-04-01"])
content = client.beta.files.download(files.data[0].id)
File.binwrite("output.txt", content.read)
```